Marcus leads a mobile app team and keeps a spreadsheet of laptops where the company's pre-edit check is supposedly active in Claude Code. The check is a `PreToolUse` hook from the Enterprise Admin Console, which needs Claude Code 2.1.336 or later.

His company's OpenTelemetry collector can produce the list. Claude Code sends one `claude_code.hook_registered` event for each hook, with `hook_source`, `hook_event` and `hook_type`. Marcus lists the `host.name` values of events whose `hook_source` is `policySettings` and whose `hook_event` is `PreToolUse`. The name is present when the console's JSON sets `OTEL_RESOURCE_INCLUDE_HOST` to `"1"` under `env`.

The event gives only the hook's event and type, not its program. A hook from a computer's own managed settings also shows `policySettings`, so a laptop can make the list without having the console's hook.